An editor accepts help tightening a manuscript and sees the edits arrive as tracked revisions, although she never enabled tracking. When Claude for Word applies a batch of suggestions as tracked changes in a document that has Track Changes off, it stores a random identifier in the document under the name `claude.trackingSwitchedOn` and turns Track Changes on for those writes. Once Track Changes is back off, it removes the value.

During the batch, the add-in also keeps a copy of the identifier in local storage, with the start time and the document's file path or URL if it has one. A copy that outlasts the batch has no time limit. It stays until the pane opens in a document holding the same identifier, or until a later such batch replaces it.